Delete Workspace Member, the Claude API's beta organization endpoint for removing a user from a workspace, returns an object with three fields on success. The `type` field gives the deleted object type. The `user_id` field is a string, and the `workspace_id` field is also a string.

```json
{
  "type": "workspace_member_deleted",
  "user_id": "user_01WxYzAbCdEfGhJkMnPqRsTu",
  "workspace_id": "wrkspc_01AbCdEfGhJkLmNpQrStUvWx"
}
```